**Review comments on a draft announcement about CMEK and search in Claude Enterprise**

An administrator drafted a message to members about the organization's customer-managed encryption key (CMEK) on Claude Enterprise. A colleague flagged four sentences.

> "Our key has protected new content since the minute we added it."

**Comment:** The timing is too strong. A key takes effect up to a day after it's added. Suggested wording: "Our key took effect within a day of setup."

> "If we ever revoke the key, everything in the search index is locked."

**Comment:** This is wrong for older content. Anything indexed before our key took effect remains under Anthropic's key until that content is updated or deleted, and revoking our key doesn't lock it. A project file indexed last year and untouched since then belongs to this group.

> "Whatever you type into search stays under our key."

**Comment:** Remove this claim. Some searches in Claude send the typed terms in the request URL, the address that the app calls to run the search. Those terms might be recorded in logs outside our key.

> "Name lookups are just filters, so they don't count as searches."

**Comment:** They do count. Search boxes that look up items such as projects, artifacts, or members by name put the typed terms in the request URL, both on the web and in the apps. The search panel in the side menu of the mobile apps is one of these boxes.

**Revised paragraph:** "Our key took effect within a day of setup. Content indexed earlier stays under Anthropic's key until it's updated or deleted, even if we revoke ours. Terms typed into name lookups, including the mobile side menu's search panel, travel in the request URL and might be logged outside our key."